**Questions administrators ask about skill analytics**

These answers concern the Claude API's Get Skill Usage endpoint, `GET /v1/organizations/analytics/skills`, which is open to Claude Enterprise organizations with a `read:analytics` API key.

*Can I see what a member named a private skill?* Usually not. For a member's own skill, private or personal-plugin, `skill_display_name` (the human-readable name field) is null because such names are not disclosed to analytics-key holders. The exception arises when the owner used the skill from Claude Code or Cowork during the requested period. The field then shows the name that client reported at the time.

*Can I tell who used a skill?* Request `group_by[]=user_id`. Each row then has a tagged `user_id` such as `user_...`, a field that appears under no other grouping.

*How do I list only private skills?* Add `filter[]=share_status:private`. The other values are `organization` and `public`. Share status is a claude.ai concept, so it is null for skills used only in Claude Code or Office, and also when share-status reporting is not yet available for your organization.

*Which plugin supplied a skill?* Read `plugin_id`, which matches the ID that the Plugins API returns. Expect null for Anthropic's plugins and whenever the plugin isn't known.

*Do the other analytics endpoints break out by product the same way?* No. `/plugins` returns only `cowork`, `claude_code` and `chat_cowork_unified` (Chat and Cowork unified), since no other surface has plugin attribution. `/artifacts` returns those three plus `chat`. `/apps/chat/projects` has no product dimension and rejects `product` in `group_by[]` or `filter[]`.